**Why a repository's hooks run after you disabled them in user settings**

Hooks from someone else's repository can still fire in Claude Code even though your user settings switch hooks off. Project settings outrank user settings, which lets the repository flip the value to `false` again. The dependable approach for a `claude -p` run is to supply the setting on the command line for that run, by adding `--settings '{"disableAllHooks": true}'` to the command.